Subtitles for a language-film streaming service get a cleanup pass from Claude Sonnet 5.6. The task is simple and the volume is large, so the developer wants each single request to finish sooner and cost less. Both an Azure deployment and a Bedrock deployment are on the table.

Setting the effort parameter to `low` suits simple or speed-sensitive work, since effort governs how many tokens a response uses. The Messages API field is `output_config.effort`.

For Claude Sonnet 5.6, Microsoft Foundry (hosted on Azure) lists effort through the Messages API. So do Microsoft Foundry (hosted on Anthropic), Amazon Bedrock (bedrock-runtime), Claude Platform on AWS and both Claude Models on Google Cloud offerings. Amazon Bedrock is the single exception: there, Claude Sonnet 5.6 is listed for effort only under Managed Agents. The Azure plan works as drawn, while the Bedrock plan points to bedrock-runtime for direct requests.